Claude in Chrome users get three habits of attention recommended by Anthropic. The first is to review carefully the prompts Claude shows before financial, personal or work-critical actions. The second is to pause and review if Claude acts unexpectedly, because some sites hide instructions that override the user's, even though Anthropic's classifiers provide a defense. The third is to report issues through the feedback options, which is how Anthropic catches attacks it hasn't seen.